In a Claude Console organization, the Admin API is the tool for managing Developer API keys, workspaces and members from code. Developer API keys are the keys that call Claude in one workspace or several. Workspaces are the units in which requests run, and every organization has a default one. Members are the people who hold an organization role such as admin or developer. Console Admin API keys manage the whole organization, and only admins create them.